IP allowlisting, when enabled for an organization, adds a setup step for Claude Code self-hosted environments (public beta, Team and Enterprise plans), which run cloud sessions on runners deployed inside your network. Before starting runners and session containers, add their public egress addresses to the allowlist. On-demand runners also need the address of the orchestrator host that launches them, and a self-hosted Agent Proxy needs its outbound address added. The allowlist should not be relied on as a network control for runner or session traffic. Apply default-deny egress at your own network boundary for that purpose.